A finance lecturer preparing a class on equity valuation wants a worked spreadsheet whose main tab she can walk through in order. She needs to know how the tab is organized before she plans the lesson.

The dcf-model skill in Anthropic's financial-services repository specifies that layout for the discounted cash flow (DCF) models that Claude builds in Excel. The DCF sheet has six numbered sections: Header, Market Data, DCF Scenario Assumptions, Historical & Projected Financials, Free Cash Flow Build, and Discounting & Valuation.

The header holds the company name, ticker and case selector, and the last section ends with the implied price per share and the implied upside or downside. Sensitivity tables go at the bottom of this same sheet so that all valuation outputs stay together. The cost of capital calculation sits on a second sheet named WACC (weighted average cost of capital).